Checking whether upgrading a package to a given version is safe, reviewing curation audit events from the last 7 days, and tracing which build produced an artifact in a repository can all be requested in Claude Code. The same goes for finding out which MCP may be installed, or provisioning a new project along with a local NPM repository. These five requests are the example prompts shown in the marketplace listing for the JFrog plugin, made by JFrog.